# How to get current, unblocked answers from a developer-help assistant on Claude Fable 5.1

An assistant that answers programming questions with a search tool, running Claude Fable 5.1 at `low` effort, can fail in two ways: it replies from memory when it should look something up, or a safety classifier blocks a harmless question with `stop_reason: "refusal"`.

**1. Raise effort where lookups matter.** At `low`, Claude Fable 5.1 reaches for search and retrieval tools less often than Claude Fable 5. Changing effort mid-conversation, for just the affected turns, is sometimes the easiest fix.

**2. Or prompt for verification.** Use the system prompt to say that recognizing a name differs from knowing its current state:

```text
When a query centers on a name you do not confidently recognize, or recognize from a fast-moving area like AI models and developer tools where the landscape shifts within months, the name itself is the thing to verify: search before answering, and include the name as the user wrote it in at least one query alongside any reformulations. This holds even when you have some background on it — partial background is exactly what makes an out-of-date answer sound authoritative, so familiarity is not a reason to skip the search.
```

**3. Explain uncommon languages.** When users bring code in a lesser-known programming language, false refusals become more likely. Tell the model what the language is and how it operates, for example by making its documentation available.

**4. Reword compile questions.** If your templates ask "Does this program compile without errors?", change them to "Are there any bugs in this program?", because the compile-check phrasing also raises the chance of a false positive.